**Telling a browser block from a server failure**

A request from a Zoom Team Chat app's page can be stopped inside the browser, by an extension, an ad blocker or a privacy filter. To rule that out before blaming the server, call the backend route with `curl`, and retry the page in Incognito or with extensions turned off for that host. The Zoom plugin's Team Chat troubleshooting guide in anthropics/knowledge-work-plugins recommends these steps when the browser displays `ERR_BLOCKED_BY_CLIENT`.